Freelance data analyst Marisol added her client's organization ID to a project's `.claude/settings.local.json` so that Claude Code would pick that organization for her at login. Now, in that project, the keyless Console sign-in she used to see is no longer offered, and she suspects a broken install.

Nothing is broken. The setting she added is `forceLoginOrgUUID`:

```json
{
  "forceLoginOrgUUID": "xxxxxxxx-xxxx-xxxx-xxxx-xxxxxxxxxxxx"
}
```

A single UUID pre-selects that organization during a claude.ai or Claude Console login, and the key has a second effect. Once it is set in any settings file, whether user, project, local or managed, Claude Code stops offering the keyless Console sign-in in the sessions that file applies to. Her project's sessions fall under that local file, which explains the missing option.